**Scoping smart reports to a functional team**

Smart reports, available on Claude Enterprise plans, are more useful when scoped to a functional team such as sales, finance, marketing, or engineering than when run across the whole organization. A team-level report produces clusters specific enough to act on. It also keeps the analysis on spend and adoption: what kinds of tasks the team does, which surfaces and connectors it uses, and what the work costs.